The host-side custom tool pattern in Claude Managed Agents has your process execute a call when the agent emits an allowed `agent.custom_tool_use` event, then answer with `user.custom_tool_result`. It is not tied to one service. A third-party API such as Linear's GraphQL API fits the shape, and so do the `gh` CLI, local eval scripts, and anything else that needs authentication or binaries located on the host.